Adding a package of instructions and code to Claude gives it new capabilities, and for that reason the decision deserves the same scrutiny as putting a new program on a machine. Origin is the first check: the package should be one you wrote or one that came from Anthropic, and anything else counts as untrusted. The destination is the second check, since production systems that can reach sensitive data or perform critical operations call for extra care during integration. Both checks belong to the security guidance for Agent Skills.